Starting a fresh TypeScript project to connect an AI agent to a weather service, a freelancer finds two similarly named packages and cannot tell which to install.

The mcp-builder skill in Anthropic's anthropics/skills repository explains that the TypeScript SDK for MCP (Model Context Protocol) has two major versions and says to pick one before writing code:

- **v2**, `@modelcontextprotocol/server`, is the current stable release and is the one to use for new servers.
- **v1**, `@modelcontextprotocol/sdk`, receives bug and security fixes only. It should be used only when the project's `package.json` already depends on `@modelcontextprotocol/sdk`.

Since the freelancer's server is new and has no existing dependency on v1, the skill's rule points to `@modelcontextprotocol/server`. A project that already depends on v1 can either stay on it or be migrated.